The `mount_path` key sets the location at which a GitHub repository is mounted for a Claude Managed Agents (beta) session. It is part of a `github_repository` resource, the array entry that a PHP application lists in the `resources` argument of `$client->beta->sessions->create`. In the entry below, `url` identifies which repository to mount, and `mount_path` places `https://github.com/org/repo` at `/workspace/repo`.

```php
$resources = [
    [
        'type' => 'github_repository',
        'url' => 'https://github.com/org/repo',
        'mount_path' => '/workspace/repo',
        'authorization_token' => 'ghp_your_github_token',
    ],
];
```